**Does a Claude API cost write-up need citations? It's only an internal doc.**

It should have them, internal or not. A Claude API cost report records which Anthropic pages were fetched, such as Pricing and Cost Optimization, and when each one was fetched, so a reader can see that the lookup happened. Each figure taken from a page carries a citation to that page beside it. A per-model rate points to Pricing, and a measured expectation for a cost lever points to Cost Optimization.

Failures go into the report too. If the Pricing page or the Cost Optimization page couldn't be fetched, write that down plainly instead of leaving the gap unmentioned.